Dozens of notes pile up in a ski resort's snow-report agent, but only one matters today: the note on lift opening times, which keeps shifting. The developer wants that note's timeline without scrolling past changes to all the others.

In Claude Managed Agents, each note is a memory (ID `mem_...`) inside a memory store, and each change to it is saved as a memory version. ListMemoryVersions accepts a `memory_id` filter that limits results to one memory:

```http
GET /v1/memory_stores/{memory_store_id}/memory_versions?memory_id={memory_id}
anthropic-version: 2026-10-21
anthropic-beta: agent-memory-2026-07-22
x-api-key: <key>
```

The list is ordered newest first, so the top entry is the latest change to the lift times. A timeline drawn from oldest to newest has to reverse that order. The endpoint is in beta, and combining its header with `managed-agents-2026-04-01` produces a 400.